**Q: One of us invited a freelancer to a Claude artifact. Is there an event that shows she accepted, and which field tells me which account did it?**

Yes. The Compliance API (`GET /v1/compliance/activities`) records `claude_artifact_invite_accepted` in the artifact owner's organization when someone outside it signs in with a verified account and accepts an invitation. From that point they can open the artifact.

Use `invitee_user_id` to identify who accepted. The record also includes `claude_artifact_id` (the artifact), `claude_artifact_invite_id` (the invitation) and `invitee_email`, the address the invitation was sent to. If the invitation was accepted with an account that has a different address, `invitee_email` is a placeholder ending in `@accepted-by-link.invalid`. The `claude_artifact_invite_created` activity with the same invitation ID then has the address.